**Q: I'm new to this. I listed some things from Asana and each record had only three fields. Where did the rest of the data go?**

Those are compact records. The endpoint reference in the asana-api skill (part of the asana plugin in anthropics/claude-tag-plugins) explains that a compact record in the Asana REST API carries only `gid`, `name` and `resource_type`. The `gid` is the key that identifies an object, and it is a string. To get more than those three fields, expand the record by naming the fields you want in `opt_fields`. The reference gives this example for the authenticated user, `GET /users/me`:

```
opt_fields=name,email,workspaces.name
```